Claude Code keeps telling Ingrid's teammate `Invalid API key`. Ingrid, who operates the company's relay server, has reissued his key twice without any change, and each attempt leaves a `401` in the server log.

An LLM gateway setup involves two credentials: the developer key that Claude Code sends to the gateway, and the provider credential that the gateway holds to forward requests upstream. When Claude Code shows `Please run /login · API Error: 401`, `Not logged in`, or `Invalid API key` with a `401` in the gateway log, the step is to check who wrote the `401`:

- **The gateway wrote it**: fix the developer key or its header.
- **It came from `api.anthropic.com` or the provider's endpoint**: fix the provider credential that the gateway holds.

Ingrid's log shows that the `401` came from `api.anthropic.com`, so she repairs the gateway's provider credential.